Ingrid, a platform administrator at a publishing house, tries to unlink a Claude Tag Bundle from a Slack channel and receives "forbidden." Her error handler prints only the status number, so every refusal looks identical in her dashboard.

Detach Bundle, the beta Claude API organization endpoint `DELETE /v1/organizations/claude_tag/bundles/{bundle_id}/targets/{target_id}`, has four specific error codes, and every one of them arrives with HTTP status 403:

- `api_key_scope_missing`
- `claude_tag_writes_not_enabled`
- `compliance_configuration_restricted`
- `organization_level_scoped_api_key_required`

Because the status is shared, it cannot tell these cases apart. The code appears in the response body as the value of `error.details.error_code`. Ingrid should log that value alongside the status so her dashboard shows which of the four applies. The endpoint can also return the general HTTP errors of the Claude API.